**Got an agent with GitHub MCP declared, an environment, a vault and a PAT. How do these go together in one Claude Managed Agents session call?**

Pass the vault in `vault_ids` and the repository in `resources`. With the TypeScript SDK's beta namespace:

```ts
const session = await client.beta.sessions.create({
  agent: agent.id,
  environment_id: envId,
  vault_ids: [vaultId],
  resources: [
    {
      type: 'github_repository',
      url: 'https://github.com/owner/repo',
      authorization_token: process.env.GITHUB_TOKEN,
      checkout: { type: 'branch', name: 'main' },
    },
  ],
});
```

The vault referenced by `vaultId` contains the GitHub MCP OAuth credential, which authenticates MCP tools such as `create_pull_request`. Your Personal Access Token goes in `authorization_token` and serves as the repo clone token; it is not the MCP auth. The `checkout` value here selects the `main` branch, and leaving it out would use the repository's default branch.